**Memory tool: what you add and what you build**

The memory tool gives Claude 4 and later models a directory of files under `/memories` that survives from one conversation to the next. Adopting it on the Claude API is a two-part job. First, put the tool's entry in the request's `tools` array:

```json
{"type": "memory_20250818", "name": "memory"}
```

Second, write a client-side handler, meaning code in your own application, for each memory command Claude can request. That handler has to refuse every path that falls outside `/memories`, a safeguard known as path traversal protection.